**Questions and answers on canceling a Claude message batch**

*What is being canceled?* A message batch is a group of Messages API requests submitted together to the Message Batches API, which processes them asynchronously at half the standard price.

*How do I cancel one in TypeScript?* With the `@anthropic-ai/sdk` package, pass the batch's `id` to the `cancel` method. In this snippet `messageBatch` is the object returned when the batch was created.

```typescript
import Anthropic from "@anthropic-ai/sdk";

const client = new Anthropic();
const cancelled = await client.messages.batches.cancel(messageBatch.id);
console.log(cancelled.processing_status); // "canceling"
```

*What does the call give back?* It returns the batch object, whose `processing_status` now reads `"canceling"`.

*How can I look at the batch afterwards?* Use `client.messages.batches.retrieve(messageBatch.id)`, the same method used for polling. It returns the current `processing_status` together with `request_counts`, which includes numbers such as `processing`, `succeeded` and `errored`.

*Are "canceling" and "canceled" the same thing?* No, they appear in different places. `"canceling"` is a `processing_status` value on the batch as a whole. `canceled` is a value of `result.result.type` on one request's result, alongside `succeeded`, `errored` and `expired`.

*How do I list the requests marked as canceled?* Iterate the results and filter on the type. The `custom_id` on each result is the label assigned to the request at submission.

```typescript
for await (const result of await client.messages.batches.results(messageBatch.id)) {
  if (result.result.type === "canceled") {
    console.log(`[${result.custom_id}] Canceled`);
  }
}
```